**Q: Honestly, I have no idea where our brand stuff is stored. My understanding is that the Brand Voice plugin has an agent for exactly this. Have I got that right?**

You have. The discover-brand agent in the Brand Voice plugin, listed in the Claude marketplace, is meant for the case where a user wants to build brand guidelines but doesn't know where the materials are. It autonomously searches enterprise platforms to find brand-related documents, transcripts and design assets. The plugin also has a skill named discover-brand and a /discover-brand command, which produces a discovery report.